**How long is the quiz at the end of Claude Academy's AI fluency course for creatives, and do I get anything for finishing?**

The Claude Academy course is called "AI Fluency for creative work", and it ends with a single course quiz. That quiz is labeled "Quiz 1 of 1" and is listed at 6 minutes, so there is only one quiz to plan for in the whole course. The item that comes up next after the quiz is a completion badge. Both the quiz and the badge sit in the final section of the course outline, which is named "Conclusion and badge". Expect the order to be the lessons first, then the 6-minute quiz, then the completion badge.